`enableWorkflows` is a Boolean Claude Code setting that overrides your plan's default for dynamic workflows. `true` turns them on for you and `false` turns them off for you. It can go in user, project, local, or managed settings.

```json
{
  "enableWorkflows": true
}
```

The key is unset by default. In that state workflows are on, except on the Pro plan, where they are off. A `true` value has no effect while another settings source, such as `disableWorkflows`, turns workflows off.